**Monitoring chats is fine, but my worry is agents. Do any Claude Compliance API partners focus on securing them?**

Several do, including Air, Akeyless Security and Bay. The Claude Compliance API is available to Claude Enterprise plans and Claude Platform customers.

Air offers posture management, real-time runtime protection and supply-chain governance across endpoint, cloud and SaaS agents from a single control plane. Akeyless Security gives Claude agents secretless, just-in-time access to databases, cloud services and SaaS APIs, which removes standing credentials, and it keeps a full audit trail of every action. Bay provides real-time visibility and enforcement for Claude across endpoints, containers and browsers. If long-lived credentials are your main concern, Akeyless is the one aimed at that problem. All three have setup guides.